# Lab session: create a Claude Tag allow entry, then fetch it back (Python SDK)

In this lab you add one domain entry, a rule that allows or blocks Claude's requests to named hosts, to a Claude Tag Bundle and read it again by ID. The Claude Tag API is a beta limited to Claude Enterprise organizations.

```python
import anthropic

client = anthropic.Anthropic()
domains = client.beta.organization.claude_tag.bundles.domains

created = domains.create(
    "capp_011CZkZjLP1cWxj5EtMmdgbq",
    match={"hosts": ["status.example.com"]},
    action={"type": "allow"},
)

fetched = domains.retrieve(
    created.id,
    bundle_id="capp_011CZkZjLP1cWxj5EtMmdgbq",
)
print(fetched.match.hosts)
```

**Observe the argument order.** The Bundle's `capp_` ID is the first positional argument of `create`, and `list` takes it the same way. In `retrieve`, the entry's `apr_` ID takes that first position and the Bundle ID moves to the `bundle_id` keyword.

**Observe the response.** The create call returns an object whose `type` is `"bundle_domain"`, with an `apr_` `id`, `bundle_id`, `match`, `action`, `read_only`, `created_at`, and `updated_at`. You sent one match field, and the API filled in the other four:

```json
{
  "hosts": ["status.example.com"],
  "ports": [443],
  "methods": ["GET", "HEAD", "OPTIONS"],
  "path_patterns": null,
  "condition": null
}
```

These five keys make up the `match` object. To cover subdomains, use a wildcard host. To restrict the entry to some paths, add path patterns.

**Observe where it applies.** A successful create stores the entry in the Bundle, and the entry applies in the channels or workspaces that the Bundle is attached to. Finish the lab by attaching the Bundle to each channel or workspace where Claude should reach `status.example.com`.